**Asynchronous generation of TRES Finance exports**

A TRES Finance export generates asynchronously in the background after its trigger query is sent. The tres-report-create skill for Claude Code warns that an HTTP 200 response containing `totalCount` confirms only that the query ran. It does not show that a report was created, which the skill verifies separately in Step 1c, and it does not show that the file is ready, which requires polling in Step 2 until the status is `DONE`.